**Q: My JSON parser chokes on the body of a streamed Claude API response. I'm calling it with raw HTTP, not an SDK. Isn't the body JSON?**

The body as a whole is not one JSON document. Without an SDK, a Claude API stream arrives as Server-Sent Events (SSE), a line-based text format. Each event has an `event:` line naming its type and a `data:` line holding a JSON payload, and a blank line separates one event from the next:

```
event: content_block_delta
data: {"type":"content_block_delta","index":0,"delta":{"type":"text_delta","text":"Hello"}}

event: content_block_stop
data: {"type":"content_block_stop","index":0}
```

Split the incoming text into events at the blank lines, remove the `data:` prefix, and hand only the remainder of that line to your JSON parser.